A `user.tool_confirmation` is the event that allows or denies a paused tool call in Claude Managed Agents, and the Python reference custom tool loop accepts the first processed one from any sender. A script that can use an API key, a Claude API access token or a self-hosted worker's cloud credentials can send that event and approve its own call. Those three kinds of credential should be kept out of the script's reach.